**`cache_control` does not go on a thinking block**

`cache_control` marks content for prompt caching on the Claude API, but it cannot be set explicitly on a thinking block, the block that contains Claude's reasoning. Such blocks still get cached. They are stored as part of the request content when a later API call includes tool results, which commonly happens in tool use as the thinking is passed back to continue the conversation. No explicit `cache_control` markers are required for this behavior to occur.